**Our Claude Enterprise members page lists "Chat" and "Chat + Claude Code" seats. Can we keep that split indefinitely?**

No, it lasts only until your next contract renewal. Some existing usage-based Claude Enterprise organizations have those two seat types, and seeing them in **Organization settings > Members** confirms that yours is one of them. Until renewal nothing changes: your current seat types and their pricing remain in place. You won't be able to continue with this billing model past that date, though. At renewal the plan moves automatically to the single Enterprise seat. Standard and Premium seats, if you've heard of those, belong to a separate, older seat-based Enterprise plan.